**Worked example: computing and reading Pass@k**

The Claude Cookbook guide "Enhancing RAG with contextual retrieval" (September 13, 2024) measures retrieval with Pass@k. Every test query has one or more golden chunks, the chunks that a correct retrieval should return. In the guide's reranking evaluation, a golden chunk is found when its whitespace-stripped text is identical to the `original_content` of one of the top k retrieved chunks.

Take an illustrative set of three queries at k=10:

| Query | Golden chunks | Found in top 10 | Score |
|---|---|---|---|
| A | 1 | 1 | 1.0 |
| B | 2 | 1 | 0.5 |
| C | 1 | 0 | 0.0 |

Each score is the fraction found. The mean over all queries is 1.5 / 3 = 0.5, and multiplying by 100 gives a Pass@10 of 50%.

The same arithmetic produced the guide's real figures on 248 codebase queries. Baseline RAG reached 87.15% at k=10, which leaves a failure rate of 100 − 87.15 = 12.85%. It scored 80.92% at k=5 and 90.06% at k=20. Contextual embeddings, which add context to each chunk before embedding, lifted the three scores to 88.12% (k=5), 92.34% (k=10) and 94.29% (k=20). No other single technique added as much; the guide describes the gain as about 5-7 percentage points.

Contextual embeddings plus Cohere reranking scored highest of all: 92.15%, 95.26% and 97.45% at k=5, 10 and 20. Its failure rate at k=10 is 100 − 95.26 = 4.74%.

These numbers were measured on codebases. The methods themselves (Contextual Embeddings, Contextual BM25 and reranking) also apply to other data, such as internal company knowledge bases, financial and legal content, and educational content.